**Q: Request went through, `response` is in hand. Which attribute has the labels? (Claude API, Python, Pydantic schema.)**

Read `response.parsed_output`. When you use structured outputs, the feature that makes Claude's response follow your schema, and call `client.messages.parse()` in the Python SDK with a Pydantic model in `output_format`, that attribute holds the classification result.

```python
class Classification(BaseModel):
    category: str
    confidence: float
    tags: list[str]
    sentiment: str


response = client.messages.parse(
    model="claude-opus-5-6",
    max_tokens=1024,
    output_format=Classification,
    messages=[{"role": "user", "content": "Classify this feedback: The box arrived dented."}],
)

print(response.parsed_output)
```

Three names work together in this pattern: `parse` is the method, `output_format` is where the schema goes in, and `parsed_output` is where the result from `claude-opus-5-6` comes out.